A run that quietly resent some of its requests looks identical to a clean run unless the runner keeps a tally. For that reason, a runner used to hill-climb a Claude-powered app (improve it round by round against a fixed eval) must make every resend visible as a counted event. It must also space the attempts out using backoff with jitter. Together these two requirements form the request-retry check that has to pass before the first round of `/claude-api hillclimb`.